Priya maintains a Model Context Protocol (MCP) server over HTTP that renders video previews. Users often give up halfway, their client closes the response stream, and her server keeps rendering for nobody. She wonders whether she needs a special "stop" message.

On HTTP, the closed stream is itself the signal. SEP-2575 ("Make MCP Stateless"), a Final Standards Track proposal created 2025-06-18, says a server MUST treat the closing of a request's SSE response stream (`Content-Type: text/event-stream`) as cancellation of that in-flight request. The disconnect is unambiguous because each request has its own response stream, so the server knows which request was abandoned. Priya should watch for the disconnect and cancel the matching render. STDIO differs: there the client sends `notifications/cancelled`.

SEP-2575 records the design as accepted, and the current MCP specification holds the authoritative requirements.